Lower-cost resolutions for Claude Opus 4.8 computer use are 720p and 1366×768. Both retain strong performance and are suited to particularly cost-sensitive workloads in which the model operates a computer from images. Run your own tests to learn which settings are ideal for your use case. Experimenting with effort, the parameter that trades intelligence against token spend, can also help tune how Claude Opus 4.8 behaves.